**`served_version_id` as the release control in a pipeline**

`served_version_id` names the version of a Claude Enterprise plugin that members receive, and on a pinned plugin it is the value a release pipeline sets. New versions from the Plugins API or a Git synchronization move `latest_version_id` forward without being served, which leaves room to test each build. Promotion means choosing the tested version. An earlier version in `served_version_id` is a rollback, and a later one is a roll forward. Choosing a version through the API pins an organization-owned plugin permanently.